Beyond rates and margin language, the Claude for Manufacturing plugin's outbound document check rejects a sendable block, the delimited text of a customer quote or supplier RFQ package, on several other grounds. It may not name any customer other than the addressee. A supplier package may not name any other supplier or state a target price. No unit price, PO number or total from the plant's purchase-order history may appear, since what the plant pays its current source is the one number a competing supplier most wants.